**Ruby dev. Rescuing `Anthropic::EnforcedSpendLimitReachedError` around a Claude API stream. Enough for the spend cap?**

It covers a request rejected before streaming begins, but not an error event sent inside a running stream. A code's dedicated class doesn't catch those events. An event may still carry an error code, so read the code from the caught error and compare values. For the monthly spend cap, match `:enforced_spend_limit_reached` in Ruby, `anthropic.ErrorCodeEnforcedSpendLimitReached` in Go, `ErrorCode::EnforcedSpendLimitReached` in Rust, or the string `"enforced_spend_limit_reached"` in SDKs such as Python, shown here with the latest version:

```python
except anthropic.APIStatusError as e:
    if e.error_code == "enforced_spend_limit_reached":
        print("Monthly spend cap reached:", e.api_message)
    else:
        raise
```

The same comparison works for any other code you want to handle. Keep a fallback path, because some error events have no code.